**My browser toolset `url_policy` (Anthropic Python SDK) already checks the scheme. A reviewer says I should also reject spaces in the URL, which feels paranoid. What could a space do?**

It can hide the real scheme from your check. The policy, which vets each `navigate` address for `browser_toolset_20260801`, gets the string untrimmed, exactly as the model wrote it. A browser, or a `strip()` in your own driver, drops whitespace and control characters before the scheme is read. An address such as `" file:"` could therefore pass your scheme check and then be opened with the `file:` scheme.

Refuse such addresses before you do any parsing:

```py
import re
from anthropic.tools import ToolError
from anthropic.tools.browser import BetaURLContext

def policy(_context: BetaURLContext, url: str) -> None:
    if re.search(r"[\s\x00-\x1f\x7f]", url):
        raise ToolError("blocked: the address contains whitespace or a control character")
    ...  # scheme and host checks follow
```